**Who issues tokens and who checks them in MCP**

Logging the user in and handing out access tokens is the job of the authorization server, whether it runs as its own service or shares hosting with the MCP server. Validating those tokens, without issuing any, falls to the MCP server in its role as OAuth resource server. The party that acts for the user is the MCP client, an OAuth client. This division applies to the OAuth flow for HTTP-based transports in the Model Context Protocol (MCP), version 2026-07-28.